**Q: We sometimes have two outages going at once. Am I right that the Rootly plugin for Claude can compare them, rather than only looking at one?**

You are right. Comparing simultaneous incidents is one of the listed uses of the plugin's `incident-response` skill, which investigates outages and active incidents with context from Rootly. The skill is also meant for requests to investigate a failure, assess its impact, or choose a mitigation or responders. Two neighboring tasks have their own skills in the same plugin: `alert-triage` assesses an alert and recommends whether to open an incident, and `retrospective` prepares the post-incident review.